# Reference card: Claude Opus 5.5 and Claude Fable 5.2 at three output caps

The output cap is the most tokens a model may produce in one turn. Anthropic varied it on an internal set of about 130 repository tasks, with a plain Claude API agent loop and one attempt per task. Claude Opus 5.5 ran at `medium`, its default, on September 19, 2026. Claude Fable 5.2 ran at `high`, its default on the Messages API.

| Cap (tokens) | Opus 5.5 solved | Opus 5.5 cost per attempt | Fable 5.2 solved | Fable 5.2 cost per attempt |
| --- | --- | --- | --- | --- |
| 16,384 (two runs) | 57.6% (58.2%, 57.0%) | $3 USD | 19.5%, 21.1% | $6 USD |
| 64,000 (one run) | 75.6% | $4 USD | 77.4% | $19 USD |
| 128,000 (one run) | 68.9% | | 78.2% | |

Both cost columns use list prices.

**Reading down a column.** The tightest cap damaged Fable 5.2 far more than Opus 5.5. The Opus 5.5 decline from 75.6% to 68.9% is not a cap effect, because none of its attempts was cut off at 64,000 or 128,000.

**Reading across a row.** Different versions of the benchmark's grading code scored the two models, so cross-model gaps carry that caveat.

**Refusals inside the percentages.** A safety refusal counted as a failed task. Opus 5.5 had two in each 16,384-token run, one at 64,000 and one at 128,000. Fable 5.2 had none at the two lower caps. At 128,000 it had one refusal, and a safety monitor in the evaluation environment stopped another attempt before it finished. That attempt also counts as a failure, although its changes so far passed the tests; leaving it out would give 78.8%.